# Configuration review: three managed MCP server entries with no-click sign-in

These draft entries for Claude Desktop 20.10192.0 or later all use the **OAuth** setting **Bring your own client**. Each turns on one of two switches that are off by default: **Auto-connect** (`oauth.autoConnect`), which uses the Windows account, or **Auto-connect with your identity provider** (`oauth.enterpriseManaged`), which uses the provider at which the user signs in to Claude Desktop.

**Entry 1: Microsoft Entra ID with Auto-connect**

```text
Client ID:    set
Tenant ID:    set
Scope:        api://<api-app-id>/<scope-name>
Sign-in flow: System browser
```

Change **Sign-in flow** to the OS identity broker, and keep the tenant's ID in **Tenant ID**. Claude Desktop then signs in with the work account added to Windows. The broker flow is also the one case in which **Scope** may lack `openid`.

**Entry 2: another provider that accepts the Windows sign-in, with Auto-connect**

```text
Client ID:            set
Authorization server: empty
Scope:                openid
```

Claude Desktop won't load this entry. It needs **Tenant ID**, a single **Authorization server** entry, or **Authorization URL** and **Token URL**. Add `profile` or `email` to the scope if the provider sends the user name or email address only with it. Put the provider's address in the Local intranet zone, and if it passes the sign-in to another host, list that host in **Additional redirect referrer hosts**.

**Entry 3: Auto-connect with your identity provider**

```text
Client ID:            set
Tenant ID:            set
Authorization server: two entries
Scope:                openid
```

Three corrections are needed before this entry loads: clear **Tenant ID**, keep one **Authorization server** entry, and add at least one scope of the service's API. The **Client ID** must come from an OAuth client registered at the connector's service.